The **Access from** table sits on each connector's page in Claude Tag admin settings. A connector gives Claude its own credential for a tool, like a warehouse service account, for use from Slack channels. The table lists every credential belonging to the connector together with the hosts that credential is sent to. One of its columns, **Used at**, shows where each credential applies. Admins read the table after adding a connector to confirm that it saved.